**We have zero data retention for Claude Code. Doesn't that mean our BAA already covers everything, and applying the unified HIPAA configuration just swaps ZDR out?**

Neither is right. With zero data retention (ZDR) for Claude Code, your Business Associate Agreement (BAA) covers Claude Code (local mode) through ZDR. Cowork, unified Claude, cloud sessions, cloud scheduled tasks, and Remote Control fall outside it.

The unified HIPAA configuration, an organization setting on Enterprise plans, is meant to replace ZDR for Claude Code, but applying it leaves ZDR in place. Talk to your Anthropic account team before you change anything, and they'll help you switch. If you'd rather keep your existing access through ZDR, don't apply the configuration.